# Review Checklist: Liquid Handler Output in ASM

Use these questions to inspect liquid handler data converted to the Allotrope Simple Model (ASM). Each one reflects the field classification guide of the instrument-data-to-allotrope skill in the Bio-Research plugin (`anthropics/knowledge-work-plugins`).

**Does any record carry a `transfer type` of "Aspirate" or "Dispense"?** Splitting the operations into separate records is wrong. One measurement stands for the whole transfer, and its `sample document` holds `source well location identifier`, `destination well location identifier`, `source well plate identifier` and `destination well plate identifier`.

**Were operations paired correctly?** Aspirates and dispenses are matched by probe number, yielding one measurement per pair. The aspirate location belongs in `source_*` fields and the dispense location in `destination_*` fields. Both `aspiration volume` and `transfer volume` should be present.

**Are sample details nested?** Look for `sample identifier`, `written name`, `batch identifier`, `sample role type` (standard, blank, control, unknown), `location identifier` (well position such as A1), `well plate identifier` (plate barcode) or `description` sitting on the measurement itself. All of them must be inside `sample document`. The `measurement identifier` and a measured value such as `absorbance` remain on the measurement in the guide's correct example.

**Where did vendor fields go?** Fields with no standard ASM term belong in a `custom information document`. The guide's example nests it in a `device control document` entry:

```json
"device control document": [{
  "device type": "liquid handler",
  "custom information document": {
    "probe": "2",
    "pod": "Pod1",
    "source labware name": "Inducer",
    "destination labware name": "GRP1"
  }
}]
```

**Did every unit come from the instrument data?** A unit may appear only if the source data states it explicitly. Where none is given, the unit is `(unitless)`. Inferring a unit from domain knowledge is not allowed.